Reading your own code is not enough to know which sampling parameters a call contains. When a framework or client library sits between your application and the Claude API, it may supply `temperature`, `top_p`, or `top_k` for you. Look at the outgoing request body if you call Claude Haiku 4.5, Claude Sonnet 4.5, Claude Sonnet 4.6, Claude Opus 4.5, Claude Opus 4.6, or Claude Opus 3 (model access on request) and depend on Anthropic's text watermark, because non-default values of those parameters might leave the generated text without it.